`setup.enabled` is the Helm value that picks the credential-provisioning mode for MCP tunnels on Claude Platform (research preview). It defaults to `true`.

| Value | Helm chart name | Mode | Tab label |
| --- | --- | --- | --- |
| `setup.enabled: true` | Managed mode | Programmatic access | With programmatic access |
| `setup.enabled: false` | External mode | Manual | Without programmatic access |

The deploy guides use two more names for these modes, the programmatic flow and the manual flow.